# Test Plan for Leaf Hashing Code (Python)

Three known hashes let you check canonicalization code before it runs against your organization's Access Transparency transparency log, a beta feature read through the Compliance API. Each event recorded in the log is a leaf. Its entry is a version byte followed by the UTF-8 bytes of canonical JSON.

The fixture is an `anthropic_access` event already in canonical form: keys sorted, no insignificant whitespace, minimal string escaping and no numbers.

```python
import base64
import hashlib

BASE = b'{"accessed_at":"2025-07-08T18:39:58Z","accessor_department":"Trust & Safety","actor":{"email_address":null,"type":"anthropic_actor"},"created_at":"2025-07-08T18:40:00Z","id":"activity_01GPXmAhizavrUuoXNn3tzeA","organization_id":"org_015gtSHLz269eTwgrH8NX5yk","organization_uuid":"25f6429a-3293-49bf-afed-cb312911554b","reason_code":"safety_review","resource_details":{"id":"msg_01HXAMPLE12345678","parent":null,"type":"message"},"type":"anthropic_access","workspace_id":"wrkspc_01PaGUP2rbg1XDh7Z9W1CEpd"}'

WITH_PROFILE = BASE.replace(
    b'"workspace_id"',
    b'"user_profile_id":"uprof_01H7Z9W1CEpdPaGUP2rbg1XD","workspace_id"',
)

def leaf_hash_b64(version, canonical):
    entry = bytes([version]) + canonical
    return base64.b64encode(hashlib.sha256(b"\x00" + entry).digest()).decode()

assert leaf_hash_b64(0x01, BASE) == "6ro7vTcFq+sYDZiiGvZaFetUIoMSLig3DGDrCKK1HFU="
assert leaf_hash_b64(0x02, BASE) == "1iKC1LbEakcNTfp8OwW4LtItQu4+/K/pzaDDLVIA5XE="
assert leaf_hash_b64(0x02, WITH_PROFILE) == "onAlpkDfdXmHPvbffiTpHAgBacf/mJCzTfNDibDrYp4="
```

**Test 1: the hash prefix.** RFC 6962 defines the leaf hash as `SHA-256(0x00 || entry)`. The `0x00` prefix is separate from the version byte. Interior nodes use `SHA-256(0x01 || left || right)`.

**Test 2: the version byte.** With no optional field present, the `0x01` and `0x02` entries share one JSON body. Only the first byte differs, and the first two assertions show that this alone changes the hash.

**Test 3: the optional key.** Version `0x02` keeps the 11 required fields of `0x01` and adds optional `user_profile_id`, which names the user profile under which the accessed or preserved data was created. It sorts between `type` and `workspace_id`, for 12 keys in total. There is no `0x01` vector for this event, because an event with a string `user_profile_id` is rebuilt under `0x02` alone.

**Test 4: extra fields.** Give your builder a served event that includes `workspace_uuid` and `transparency_log_leaf_index`. Neither belongs to a leaf version, so the output must match what the builder produces without them.